plan-payroll is a skill in Anthropic's Small Business plugin, intended for small business owners whenever payroll is the worry. Its description lists example requests that should bring it into use: "can I make payroll," "payroll is due Friday," "plan payroll," "will I have enough to pay the crew," and "I need to run payroll but money is tight." The skill answers these with a cash forecast, overdue-invoice reminders where needed, and a prepared payroll run.